**Assembling a prompt evaluation workflow**

Prompt evaluation workflows, which score Claude's responses to measure how well a prompt performs, have no single required form. They can be put together in many different ways, and various open source and paid tools exist for the job. Claude Academy's Claude with Amazon Bedrock course focuses on the core process because understanding it lets you begin with a simple implementation and gradually add more sophisticated evaluation criteria as your needs grow.